**Q: We need to show which Zoom Rooms have a Zoom Phone license and which haven't been assigned yet. Am I right that one scope handles both lists?**

That's correct, according to the granular scopes reference in the Zoom plugin, a partner-built Claude plugin in Anthropic's knowledge-work-plugins repository. The reference maps Zoom API endpoints to OAuth scopes, and it shows identical entries for your two calls. "List Zoom Rooms under Zoom Phone license" and "List Zoom Rooms without Zoom Phone assignment" both use `phone:read:list_rooms:admin` or `phone:read:list_rooms:master`. The two lists are separate endpoints, but they share the `list_rooms` resource name. Neither endpoint is listed with an unsuffixed scope, so the choice is between the `:admin` and `:master` forms.